**Workload Identity Federation is optional for session creation**

Workload Identity Federation provides one way to authenticate to the Claude API: a workload exchanges its identity token for an access token. It isn't a requirement for creating a Claude Managed Agents (beta) session that will run in a self-hosted sandbox. The API accepts other credentials as well, an API key among them. A request that creates a session, including one that passes file references in `metadata`, can use a credential of that kind in place of a federated token.